**`messages.stream()` and raw JSON schema**

`messages.stream()`, a streaming method of the Anthropic Python SDK, began accepting a raw JSON schema in version 0.76.0, released on 2026-01-13. The same version gave the client support for binary request streaming. These were two of the three features in 0.76.0; the third was tool runner support for server-side tools. Python installations before 0.76.0 predate both the raw schema option and binary request streaming.